Henrik, a training lead at a software vendor, trimmed the main instruction file of his onboarding package for Claude by moving most of the text into three other markdown files beside it. He assumes those files now sit outside the size guidance.

Claude skills load through progressive disclosure, in three stages: metadata that is always visible, instructions that load when the skill is relevant, and resources that load during execution. In the Claude Cookbook notebook "Building Custom Skills for Claude", published October 15, 2025, the instructions stage covers all of a skill's `.md` files, not only `SKILL.md`, and under 5,000 tokens is the recommendation for that stage. By that description, Henrik's three extra files load with the instructions. Splitting them helps organization, but he should count them together against the recommended 5,000 tokens. Scripts and other files belong to the third stage, where token cost is as needed.